A technical lead at a game studio is onboarding a contractor who will bring Zoom calls into a virtual showroom. Before Monday she wants a checklist of what must exist so the contractor can start coding.

The `build-zoom-meeting-sdk-app` skill in the Zoom plugin, part of Anthropic's anthropics/knowledge-work-plugins repository, lists three prerequisites for the Zoom Meeting SDK. The first is a Zoom app with Meeting SDK credentials. The second is an SDK Key and Secret from Marketplace; the secret is what signs the signature used to join meetings. The third is a platform-specific development environment, and the skill names eight: Web, Android, iOS, macOS, Unreal, Electron, Linux or Windows. Because the showroom runs on Unreal, that is the environment on her list, alongside the app and its key and secret.